**Where does `eager_input_streaming` go with `betaZodTool`?**

*I've seen it both inside the `betaZodTool` call and spread outside it. Which one is right for the Claude API TypeScript SDK?*

It depends on your `@anthropic-ai/sdk` version, and the dividing line is 0.136.0. The flag makes tool input stream as it is generated, and `betaZodTool` is the beta helper that defines a tool from a Zod schema. On 0.136.0 and later, pass the flag as an option. Before 0.136.0, spread the returned tool and add the flag to that object.

```typescript
import { betaZodTool } from "@anthropic-ai/sdk/helpers/beta/zod";
import { z } from "zod";

// 0.136.0 and later
const current = betaZodTool({
  name: "get_weather",
  description: "Get current weather for a location",
  inputSchema: z.object({ location: z.string() }),
  run: async ({ location }) => `72°F and sunny in ${location}`,
  eager_input_streaming: true,
});

// Before 0.136.0
const older = {
  ...betaZodTool({
    name: "get_weather",
    description: "Get current weather for a location",
    inputSchema: z.object({ location: z.string() }),
    run: async ({ location }) => `72°F and sunny in ${location}`,
  }),
  eager_input_streaming: true,
};
```